Keeping dependencies lean matters to the author of a ferry-timetable Q&A service, written in Python on Azure Kubernetes Service with Entra Workload Identity. It already uses `requests`, and it needs a Microsoft Entra token to exchange for Claude API access through Workload Identity Federation.

One form POST to the tenant's token endpoint is enough. The Kubernetes-projected token file serves as the client assertion:

```python
import os
from pathlib import Path

import requests


def fetch_entra_token_via_federation() -> str:
    federated_token = Path(os.environ["AZURE_FEDERATED_TOKEN_FILE"]).read_text()
    response = requests.post(
        f"https://login.microsoftonline.com/{os.environ['AZURE_TENANT_ID']}/oauth2/v2.0/token",
        data={
            "client_id": os.environ["AZURE_CLIENT_ID"],
            "grant_type": "client_credentials",
            "scope": "api://<APP_ID>/.default",
            "client_assertion_type": "urn:ietf:params:oauth:client-assertion-type:jwt-bearer",
            "client_assertion": federated_token,
        },
        timeout=5,
    )
    response.raise_for_status()
    return response.json()["access_token"]
```

`<APP_ID>` is the client ID of the app registration representing the Claude API audience, while `AZURE_CLIENT_ID` is the managed identity's client ID. The function goes to the Anthropic Python SDK as `identity_token_provider`.